**In the Zoom plugin's field operations scenario for Android, snapshots are optional rather than a required part of the flow. Have I got that right?**

That's right. The "Field operations collaboration" scenario, from the Android guide in the `video-sdk` skill of the partner-built Zoom plugin in Anthropic's knowledge-work-plugins repository, words it as "Capture optional snapshots/logging using event timeline." The snapshots and logging are optional, and the event timeline is what the app uses to capture them. The other point in this Zoom Video SDK scenario is the live view: on-site staff share their camera feed with remote experts.